**Is there a way to read my Claude Managed Agents agents into a Terraform configuration, and what do I have to pass in?**

Use the `anthropic_beta_agents` data source from the Anthropic Terraform provider, which is published at the source address `anthropics/anthropic` and is in public beta. It returns agents in a read-only attributes list called `items`. Nothing is required as input, because all five of its arguments are optional: `betas`, `created_at_gte`, `created_at_lte`, `include_archived` and `max_items`. An empty block is therefore enough:

```hcl
data "anthropic_beta_agents" "all" {}

output "agent_names" {
  value = [for a in data.anthropic_beta_agents.all.items : a.name]
}
```

Since the provider is beta pre-release software, Anthropic notes that breaking changes may require updates to your configuration.